An architecture firm's office admin is restoring Claude's access to a project files API that only two Slack channels used. The old grouping isn't available to pick, so she considers dropping the link into the design team's existing group and adding the two channels there.

That shortcut widens access. When a Claude Tag authorization server's original access bundle isn't offered on reconnection, or the dialog shows no list, the right move is a bundle for that server alone. In an existing bundle, the connection would reach every place where that bundle already applies, and any place she added would get everything else in the bundle.

She clicks **New bundle** if the dialog shows it, enters a **Bundle name**, clicks **Create bundle**, then **Connect server**. After restoring any limits in **Edit connection**, she applies the bundle only to the two channels noted before removal.